**Can I attribute Claude Code cost to MCP servers?**

*New to monitoring here. We've connected a few MCP servers to Claude Code. Can the OpenTelemetry data show which ones the spending relates to?*

Yes, through two attributes on `claude_code.cost.usage`. `mcp_server.name` identifies the MCP (Model Context Protocol) server whose tool result the API request consumed, and `mcp_tool.name` identifies the tool. A request that consumed no MCP tool result has neither attribute.

Built-in, claude.ai-proxied, and official-registry servers are named verbatim. Servers you configured yourself can show up as `"custom"`. Tool names follow the same redaction, except that a tool can read `"custom"` even when its server shows a `plugin_<plugin>_<server>` name. Set `OTEL_LOG_TOOL_DETAILS=1` to receive real names in both attributes.